**Comparison: common assumptions and what the OpenShell quickstart does**

The NVIDIA OpenShell quickstart for Claude Managed Agents, part of anthropics/claude-quickstarts, runs each session's tools in a self-hosted sandbox governed by `policy.yaml`. Its scope is narrower than a newcomer might assume.

| Assumption | What holds |
|---|---|
| The policy governs every tool. | `web_fetch`, `web_search` and MCP servers run on Anthropic's side and never pass through the sandbox. Because `policy.yaml` cannot govern them, the agent file turns the two web tools off. |
| Skills and memory stores are included. | Neither is covered. Skill files should be baked into the image, and the neighboring `docker-memory` quickstart deals with memory. |
| Stopped sandboxes disappear. | They are never removed automatically. Each keeps `/workspace` for its session's next message. |
| Deleting sandboxes removes everything. | The agent, the environment, the session and the `shs-openshell` image all stay. |
| NVIDIA's `latest` documentation always matches. | `latest` follows the newest release, and the quickstart is tested on 0.1.2. In a conflict, use `docs/how-it-works/policies` at tag `v0.1.2` of NVIDIA/OpenShell. |

Since removal is manual, the operator performs it. Press Ctrl-C in every `start.sh`, the script that polls for sessions. Once no session is live, one command deletes all the sandboxes and their logs:

```sh
openshell sandbox delete $(openshell sandbox list --selector app=shs-openshell --names)
```

Run with none remaining, it halts with `required arguments were not provided`, which does no harm. The leftovers are the user's to keep or remove: the Console archives the agent and environment, and `docker rmi shs-openshell` drops the image. The environment key should be revoked in the Console when the user is done with it.